To have Claude follow the same tone, formatting, or rules on every task in a workspace, a Claude Cowork user writes them into a classic project's instructions. Work that repeats belongs in the project's scheduled tasks. Reference material, whether a local folder, a linked chat project, or a pasted URL, goes under context. What Claude remembers from work done there is the project's memory. Every Cowork project carries its own set of these four parts.